A thrift-store chain sorts donated clothing descriptions into categories like "outerwear" and "kids." Wanting steady labels, the developer dialed the randomness down when building on Claude Haiku 4.5, and a colleague later added two more tuning values to the config file. The migration to Claude Haiku 5.5 now trips on errors.

Those values are the sampling parameters: `temperature`, `top_p` and `top_k`. Including them in a Claude Haiku 5.5 request can return an error, a breaking change from Claude Haiku 4.5. The remedy is to omit all three.

In practice, the developer removes the keys from the request instead of hunting for acceptable numbers, and checks config defaults and wrapper functions that might add them back. The setting Claude Haiku 5.5 offers for trading response quality against speed and cost is `effort`, which is optional.